**The Cookbook RAG judge was inconsistent about extra detail**

The LLM judge in the recorded run of the Claude Cookbook's Retrieval Augmented Generation guide (July 2, 2024) was Claude 3.5 Sonnet, and it did not handle additional content uniformly. Most of the time it accepted generated answers that elaborated beyond the reference answer. In one case it returned false because the answer added a point about a developer community that the reference did not mention. The judge acknowledged that this claim did not directly contradict the reference, and said it should be conservative about unsupported claims.